**Q: Do I need to do the string substitution myself on the client side when I use an MCP prompt with variables? I was about to write a templating helper.**

No helper is needed. With Model Context Protocol (MCP) prompts, the client supplies arguments when it requests the prompt, and those arguments are passed to the prompt function on the MCP server as keyword arguments. The function uses them to fill in its variables. From a Python client the request is:

```python
result = await self.session().get_prompt(prompt_name, args)
```

Each entry in the `args` dictionary becomes a keyword argument. Sending `{"doc_id": "plan.md"}`, for instance, gives the prompt function a `doc_id` argument with the value `"plan.md"`. The messages returned in `result.messages` already contain the interpolated value.